Nadia runs two very different channels: a quiet one for leadership announcements and a busy help channel for the office staff. She wants Claude silent in the first unless someone calls on it, and free to step in on the second. Claude Tag, which brings Claude into a workspace's channels, supports this because proactivity is a per-channel setting. It ranges from only replying when tagged to acting on its own. Nadia changes it by asking Claude in the channel concerned, so she posts "@Claude only reply here when someone tags you" in the announcements channel and asks it to act on its own in the help channel. One exception applies: if an admin has locked the setting, asking Claude won't change it.